**`claude rm` and `claude respawn` for a Claude Code session with no saved conversation**

These two commands are the choices Claude Code offers when a background session's saved conversation is no longer on disk because transcript cleanup removed it. `claude rm <id>` deletes the session's row. `claude respawn <id>` starts a fresh conversation by running the session's original prompt again. In certain kept cases, `claude rm` does not delete: it leaves the row and the worktree in place and names the reason.

```bash
claude rm 7c5dcf5d
claude respawn 7c5dcf5d
```